A developer at a travel-booking startup has handed a long itinerary-planning job to an agent built on Claude Managed Agents. She wants to watch it work as it happens and nudge it if it heads toward the wrong city, without writing a monitoring tool of her own.

The ant CLI has a command for this: `ant beta:sessions connect`. It attaches her terminal to a Managed Agents session that already exists, loads the transcript so far, and keeps following it live while the agent continues.

```bash
ant beta:sessions connect sesn_011CZkZAtmR3yMPDzynEDxu7
```

The connection lets her act as well as watch. She can send the agent a message, interrupt it, or allow or deny a tool call that is waiting for approval. The command needs version 1.32.0 or later of the CLI.